Kwame's MCP server queries a slow weather archive for an agricultural consultancy. Users sometimes give up on a tool call, but the request to the archive keeps running, and on bad days it hangs with no limit. The mcp-builder skill's Node/TypeScript guide for MCP SDK v2 handles both problems with one abort signal.

Each tool handler passes `ctx.mcpReq.signal` to the shared upstream helper, `apiRequest`, so that a cancelled call also cancels its upstream request. The helper combines that signal with a timeout before giving it to `fetch`:

```typescript
const response = await fetch(url, {
  headers: { Authorization: `Bearer ${API_KEY}`, Accept: "application/json" },
  signal: AbortSignal.any([signal, AbortSignal.timeout(30_000)])
});
```

The combined signal aborts when the client cancels the call or after 30 seconds. If Kwame is porting older code, the v1 SDK's `extra.signal` is the value that became `ctx.mcpReq.signal` in v2.